**Why a server cannot trust the client's word about who the user is**

Any identity that a client reports to a server could be forged. A server that accepted it unchecked might act for the wrong person. For this reason the Model Context Protocol (MCP, version 2026-07-28) places a MUST NOT on servers: no reliance on client-provided user identification without server verification. The recommended course, at SHOULD level, is to follow MCP security best practices. This rule belongs to elicitation, the mechanism by which MCP servers request information from users via the client.